**The 5-minute limit on a fetched key set**

The 5-minute limit caps how long an authorization server may keep a fetched copy of a self-hosted Claude Managed Agents deployment's key set. That key set, found at the deployment's `jwks_uri`, verifies the workload authorization grants (signed JWTs) that the deployment trades for access tokens. A pasted key set falls under a different rule: the administrator replaces it at once with each whole new set. The replacement also covers any client registered under those keys.